**Q: We've locked down Claude Code through server-managed settings. Our contractors use their own laptops, but since they can't edit our admin console, they can't get around the policy, correct?**

That isn't correct. Server-managed settings, which Claude Code fetches from Anthropic's servers for Claude for Teams and Claude for Enterprise organizations, give you centralized policy enforcement, but the enforcement happens in the client. They are a client-side control and not a security boundary. On an unmanaged device like a contractor's personal laptop, the user can bypass them without admin or sudo access. If you need stronger guarantees, use endpoint-managed settings, which are deployed directly to devices enrolled in an MDM (mobile device management) solution.